Sam works in one subfolder of a large shared repository and trusted only that subfolder. Claude now requests permission just to view the version history, which it didn't do before.

Claude Code 2.1.349 changed Claude's `git status`, `diff` and `log` to ask first where you trust only a folder inside the repository. Auto mode, one of the permission modes, is the exception. Sam can end the questions by trusting the repository's top folder. If the repository is the home folder itself, the option to use is:

```
--add-dir ~
```

Sam's teammate on Windows faces a related change. Auto mode there now assumes you have uncommitted work when `git` comes from Cygwin or MSYS2. Putting Git for Windows first on `PATH` lets auto mode check for uncommitted work.